Comparing runs with a skill against runs without it takes aggregates, and skill-creator (anthropics/claude-plugins-official) records them for three measures: `pass_rate`, `time_seconds` and `tokens`. Each measure gets a `mean` and a `stddev` under both `with_skill` and `without_skill`, and the example schema shows `min` and `max` too. The differences are written as strings, not numbers, under `delta`. Together these three keys form the `run_summary` object of `benchmark.json`, the file output by Benchmark mode.

```json
"delta": {
  "pass_rate": "+0.50",
  "time_seconds": "+13.0",
  "tokens": "+1700"
}
```